Some large websites decided to keep Anthropic's agent from visiting them, and they made that choice because Anthropic offered it. Prior to the product's launch, the company reached out to several large sites with the option of blocking visits. The product in question is Claude Duet, the agent that uses a cloud browser to carry out tasks on a person's behalf.